**View memory files in Claude Tag**

View memory files is the option that opens a memory store kept by Claude Tag, Claude working in a team's Slack channels. It sits in the ⋯ menu on a workspace's or channel's page, and an Owner of the Claude organization can use it to read, edit, or delete the store. People who aren't Owners have a conversational route: anyone in a channel can curate its memory by asking Claude Tag what it remembers.